Instrument Data to Allotrope (`instrument-data-to-allotrope`) is added to a Claude Team or Enterprise organization by an Organization Owner. With the skill's ZIP file downloaded, and with skills and code execution both switched on in Organization settings, the owner opens the organization's skills and plugins, selects the add button at the top, and uploads the ZIP file.